A wholesale bakery's order assistant gave a summary that the sales manager doubts. To check it, the developer wants the exact text that Claude's script printed and a sign of whether the script ran cleanly.

With programmatic tool calling on the Claude API (code execution tool `code_execution_20260120` or later, on a supported model such as Claude Opus 5.6), both appear once the code finishes:

```json
{
  "type": "code_execution_tool_result",
  "tool_use_id": "srvtoolu_abc123",
  "content": {
    "type": "code_execution_result",
    "stdout": "Top 5 customers: ...",
    "stderr": "",
    "return_code": 0,
    "content": []
  }
}
```

The printed text is in `stdout`, inside the nested `code_execution_result`. Beside it sit `stderr`, `return_code`, which is 0 in this successful run, and `content`. The outer block's `tool_use_id` is the ID of the `server_tool_use` block that holds the script, so the developer can put the code and its output side by side.